Under 120 words is the limit for a prospect's first message, and each later touch in the sequence must carry a new reason for being sent. To sound like the owner, the copy relies on a shared voice profile; where there is none yet, 15 to 30 messages the owner actually sent are used to build it first. Drafts go through a check named the slop test ahead of the owner's review. This work is done on the approved prospect list by `outreach-composer`, the third step of the grow-pipeline skill in Anthropic's Small Business plugin.